**Five default next steps for the lawyer to choose from**

Draft the X, escalate, get more facts, watch and wait, or something else: these five branches are the defaults for the decision tree that closes a feature risk assessment. They are not fixed, and Claude is instructed to adapt them to the assessment it has just written. Choosing a branch is left to the lawyer. The tree follows the `## Outputs` heading of CLAUDE.md, the plugin's configuration file, and the instruction to finish with it comes from feature-risk-assessment in Anthropic's claude-for-legal product-legal plugin.